Analytics > Claude Code is the page where Team and Enterprise plans show Claude Code usage analytics, and its address is claude.ai/analytics/claude-code. To open it, log in with an Owner or Primary Owner account, click your initials or name in the lower left corner, and navigate to Analytics > Claude Code. Once there, select either the "Usage" tab or the "Value" tab.